Some bidders' pictures never show up in Aiko's Windows app for live cattle auctions, and she wants her program to log why.

According to the Windows Video SDK example in the Zoom plugin for Claude (`anthropics/knowledge-work-plugins`), canvas subscription failures are handled in a delegate callback, `onVideoCanvasSubscribeFail`. A canvas subscription is the request that has the SDK render a user's video into an app window. The callback receives the reason, the affected user and a handle, so it can name the user and switch on the cause: an existing 1080p/720p subscription, an exceeded limit, or calls made too often.

```cpp
void onVideoCanvasSubscribeFail(ZoomVideoSDKSubscribeFailReason reason,
                                 IZoomVideoSDKUser* user, void* handle) override {
    switch (reason) {
        case ZoomVideoSDKSubscribeFailReason_HasSubscribe1080POr720P:
            std::cout << "Already have a 1080p/720p subscription" << std::endl;
            break;
        case ZoomVideoSDKSubscribeFailReason_HasSubscribeExceededLimit:
            std::cout << "Subscription limit exceeded" << std::endl;
            break;
        case ZoomVideoSDKSubscribeFailReason_TooFrequentCall:
            std::cout << "Calling too frequently - add Sleep(200)" << std::endl;
            break;
    }
}
```